**`OUTPUT_SCHEMA` in the agent-sdk-workshop**

`OUTPUT_SCHEMA` is a field added to a breakout agent's `config.py` in Anthropic's agent-sdk-workshop to hold a schema for structured output (schema-validated JSON) in the Python Claude Agent SDK. Here it holds `AccountBriefing`, the dataclass describing an account briefing. A block added to `_build_options()` in `agent_base.py` reads the field and, when it is set, passes it toward `ClaudeAgentOptions`. The pattern is conceptual: the exact SDK parameter name may vary by version and must be confirmed against current docs.

```python
# In config.py
OUTPUT_SCHEMA = AccountBriefing

# In agent_base.py, in _build_options()
output_schema = getattr(config, "OUTPUT_SCHEMA", None)
if output_schema:
    options_kwargs["output_schema"] = output_schema
```